Some transcript entries in a hillclimb eval report need more than a role and text. To identify which tool a call or result belongs to, an adapter sets `name`. To preserve an assistant's extended thinking in a collapsible block, it sets `thinking`. Artifacts tied to the entry go in `attachments`, typed as `Attachment[]`.

```json
{ "role": "assistant", "content": "The total is 42.", "thinking": "Add both columns first." }
```

All three can be left out. They are the optional fields of a `Turn` in version 2 of the hillclimb state schema.